"Thread to PR" is one of the use cases in "The Claude Tag guide for startups," written by Michael Segner and Jacqueline Wibowo and dated November 13, 2026. Claude Tag lets a team tag @Claude in a Slack channel and assign it tasks. In this use case anyone, technical or not, raises an idea in a thread, where product, engineering and GTM (go-to-market) give live feedback. Claude then turns the thread into a draft pull request (PR) that reflects everyone's input. The guide presents it as an answer to small customer requests getting lost.